**Q: Is there one guide that gets a self-hosted sandbox running end to end, and what will it have me set up?**

Use the self-hosted sandboxes quickstart for Claude Managed Agents (beta). It covers all three new pieces:

- A `self_hosted` environment, whose ID goes into new sessions and deployments.
- An environment key, which you generate in the Claude Console.
- A worker, the program you run to carry out the agent's bash and file tool calls on your machines and return the results.

The key doesn't apply everywhere. Workers on Claude Platform on AWS and Claude Models on Google Cloud (Anthropic managed) authenticate with platform credentials instead. On the Google Cloud platform, you also write the worker yourself rather than running a prebuilt one.